The fast decision tree of the Video SDK Flutter preflight runbook, a file in the Zoom plugin of anthropics/knowledge-work-plugins, ends with an entry on updates. When behavior becomes inconsistent after an update, the runbook points to a version mismatch between the wrapper and the native SDK. In its cleanup and upgrade check, the same runbook advises re-checking SDK version compatibility before deployment updates.